**Help desk reply: "Our workspace says Not copied to your storage"**

*Question from an administrator:* We use Enterprise Frontier Safeguards (EFS, in beta) on Claude Platform and already connected a bucket. Why does one field still read **Not copied to your storage**, and why are there no Safety Cases in the bucket?

*Reply:* The **Enterprise Frontier Safeguards** card has two storage settings per workspace, and you have filled in one. **Sealed Safety Data storage** is the required setting. It offers only your own storage and receives the encrypted prompts, responses, and model reasoning. The field you're looking at is **Safety Case and Transcript storage**, and its current value means that Anthropic doesn't copy Transcripts (readable prompts and responses) or Safety Cases to your storage.

On Claude Platform that state is allowed, because the second bucket is optional there. The consequence is that your team gets Safety Cases only if your organization has access to the Safety Cases API. On Claude Platform on AWS and on Claude Models on Google Cloud (Anthropic managed), EFS requires a bucket for this setting as well.

You may not need another bucket. On Claude Platform the one under **Sealed Safety Data storage** can be selected for the second setting, either when you first save or later, on one condition per provider:

- **Amazon S3:** the bucket must be able to receive Transcripts and Safety Cases.
- **Google Cloud Storage:** the Data retention page must show that setting.

Selecting a bucket brings both kinds of data. Transcripts and Safety Cases go to the same bucket, and there is no way to take the cases while declining the Transcripts, or the reverse.